**Lookups that stall on automatically mounted folders**

At a university lab, researchers work in folders under `/net` that an automounter mounts on demand. Ingrid, the systems administrator, hears that Claude Code pauses there, and she traces the wait to the automounter.

Claude Code looks in the folders above the working directory for files such as `CLAUDE.md`, skills and `.mcp.json`. `CLAUDE_CODE_AUTOMOUNT_ROOTS` lists automount root folders for it to skip during that search, and it is meant for exactly this case, where the lookups wait on an automounter.

```bash
export CLAUDE_CODE_AUTOMOUNT_ROOTS="/net:/misc"
claude
```

Multiple paths are separated with `:` on Unix and `;` on Windows. Every entry has to be an absolute path with no symlink in it, so Ingrid checks the real location of each root first. The variable requires Claude Code v2.1.323 or later.